**`refusing to start: this pod can still reach` and three fixes to try**

`refusing to start: this pod can still reach`, followed by an address, is what the `worker` container of a self-hosted Claude Managed Agents sandbox logs on Kubernetes when a startup check fails, meaning that the pod connected to an address that should be blocked. Common fixes are:

- Make the network plugin enforce policies for that address's IP version, IPv6 included.
- Exclude sandboxes from a network policy or host firewall rule of yours that opens the address.
- Turn off the node's DNS server, such as NodeLocal DNSCache or LocalDNS on AKS, and update any `gke.dns` value in `cma-values.yaml` to match.